Model selection for latency on the Claude API should draw candidates from both sides of the current model. Smaller models are the obvious group, but models above the current one belong on the list too. The reason is that a more capable Claude model sometimes finishes a task in fewer turns. Since the total time of a task depends on how many calls it takes, moving up can be worth timing.